# Code review: a CMEK key policy statement for Claude Platform on AWS

A teammate proposed changes to the AWS KMS key policy of a customer-managed encryption key (CMEK) on Claude Platform on AWS. The draft `kms:DescribeKey` statement dropped its condition:

```json
{
  "Sid": "AllowClaudePlatformOnAWSDescribe",
  "Effect": "Allow",
  "Principal": {
    "Service": "aws-external-anthropic.amazonaws.com"
  },
  "Action": "kms:DescribeKey",
  "Resource": "*"
}
```

The pull request description also suggested adding `aws:SourceAccount` and an IP-based restriction, and it mentioned confirming the principal name with someone over chat.

**Comment 1: restore `aws:SourceArn`.** All organizations on Claude Platform on AWS share this service principal. The `aws:SourceArn` condition is what confines its access to workspaces in our organization's AWS account, so it stays on both service principal statements: this one and the one granting `kms:Encrypt`, `kms:Decrypt`, and `kms:GenerateDataKey`. Add back:

```json
"Condition": {
  "ArnLike": {
    "aws:SourceArn": "arn:aws:aws-external-anthropic:*:<AWS_ACCOUNT_ID>:workspace/*"
  }
}
```

**Comment 2: skip `aws:SourceAccount`.** Anthropic's calls to the key send the source ARN and nothing for that condition key, so it should not be added.

**Comment 3: no IP-based restrictions.** These should not be used in this key policy.

**Comment 4: verify the principal against published documentation.** The name `aws-external-anthropic.amazonaws.com` is correct because Anthropic publishes it. A name that arrives by chat or email must never be used.

**Comment 5: keep the structure.** The sample policy has three statements. `arn:aws:iam::<AWS_ACCOUNT_ID>:root` gets `kms:*`, the service principal gets the three crypto actions, and `kms:DescribeKey` sits in its own statement for that principal. Every `<AWS_ACCOUNT_ID>` should be the account that hosts our organization.